Organization webhook endpoints, a beta feature of the Claude API, are turned on by Anthropic for each organization individually. Until that has happened for a given organization, its requests to `DELETE /v1/organizations/webhooks/{webhook_endpoint_id}` return `404`. Enablement is separate from the header requirement: every request must also include `anthropic-beta: webhooks-2026-10-07`. The feature is not available to organizations with HIPAA readiness enabled.